# How to Connect Anaqua to the ip-legal Plugin After Onboarding

Anaqua is one of the IP management systems that the ip-legal plugin, part of Anthropic's claude-for-legal repository, can work with. If the plugin's cold-start-interview skill reported Anaqua as missing during onboarding, the plugin still works: the portfolio lives in `portfolio.yaml` and you update it by hand. Connecting Anaqua lets the renewal-watcher pull the portfolio register automatically.

1. **Add the connector.** The skill instructs Claude to explain how to connect anything that is missing, and its example steps for Anaqua depend on where you work.
   - In Claude Cowork: Settings → Connectors → Add → Anaqua → sign in.
   - In Claude Code: add the Anaqua MCP to your config or via `/mcp`.

2. **Re-run the connector check.** Integrations set up later are picked up by running:

   ```
   /ip-legal:cold-start-interview --check-integrations
   ```

3. **Read the mark next to Anaqua.** The skill defines three possible results.
   - **✓ connected (tested):** a test call, such as a simple list or search through an MCP tool, returned a successful response. Claude is told never to give this mark on configuration alone.
   - **⚪ configured but not verified:** the connector could not be probed, so open your MCP settings to confirm it.
   - **✗ not found:** the report states which feature falls back to which manual alternative and how to connect.

Any feature still lacking its connector is meant to fall back to a manual alternative rather than fail silently, so while Anaqua remains unconnected you keep maintaining `portfolio.yaml` yourself.